Reporting "no similar marks found in the databases searched" is acceptable only after a real database search has taken place. A finding of "not confusingly similar" is off limits in every case. Two phrasings cover uncertainty instead: "Factors cut both ways; attorney judgment required." and "Similar marks found — confusion assessment required before adoption." These limits on what Claude may conclude in a first-pass trademark check are set by the `/ip-legal:clearance` skill in Anthropic's claude-for-legal repository.